How many words fit in a million tokens depends on the Claude model's generation. About 750k words fit on older models, while the newer estimate is roughly 555k words or 2.5M Unicode characters. An estimate made with the older ratio therefore overstates capacity on newer models. The dividing line is the current tokenizer, which arrived with Claude Opus 4.7.